`cma-dispatcher` (anthropics/anthropic-cli) loses its per-sandbox nonces on restart, so on the direct path (`direct`) it resolves each earlier Sandbox once that Sandbox's pod is gone. A Sandbox with no recorded handoff and no stored workspace claim is deleted, and the next handoff recreates it. One stored with a claim, or past its first work item collection, is kept and re-armed: the dispatcher suspends it if it is not already suspended, writes a fresh nonce Secret and points the fetch container at it. Any failed read while resolving such a Sandbox fails the handoff.